Keeping cache hits through a multi-turn Claude API conversation with thinking takes a simple habit: return the thinking blocks exactly as they were received. As long as the model receiving the request can read them, the prompt cache continues to match. Trouble arises if a block is not preserved on a request and the API removes it, because the prefix then differs starting at that spot. Such a dropped thinking block costs the request cached messages only, with cached tools and system content untouched.